The AthenaHQ plugin for Claude includes a set of analytics capabilities for brands tracking their appearance across AI answer engines. These cover nine areas: share of voice, mention rate, citation rate, average position, trends, prompts, sources, attributes and competitor benchmarks. Analytics is one of four key capabilities of the plugin, alongside workspace management, content workflows and account context.